**Knowing when the Claude Code orchestrator loses its link to Anthropic**

*What should page me if our autoscaling piece can't talk to Anthropic anymore?*

That piece is the orchestrator, the optional process that starts runners as sessions queue in a Claude Code self-hosted environment (public beta, Team and Enterprise plans). The sample Prometheus rule `ClaudeOrchestratorDisconnected` fires when it cannot reach the Anthropic control plane:

```yaml
- alert: ClaudeOrchestratorDisconnected
  expr: claude_code_self_hosted_orchestrator_connected == 0
  for: 2m
  labels: {severity: critical}
  annotations:
    summary: "Orchestrator {{ $labels.pod }} cannot reach the Anthropic control plane"
```

`claude_code_self_hosted_orchestrator_connected` is `1` when the latest poll succeeded and falls to `0` after any failed poll. The rule waits for two minutes at `0` and carries `critical` severity. As with every sample rule, tune it for your fleet.